**Model list for quiet-agent progress updates**

The quiet-agent progress-update pattern, which asks Claude for a status after several silent tool-calling steps, is in beta under the header `thinking-display-updates-2026-08-18`. Its listed models are:

- Opus: `claude-opus-5-6`, `claude-opus-5-5`
- Sonnet: `claude-sonnet-5-6`, `claude-sonnet-5-5`
- Fable: `claude-fable-5-2`, `claude-fable-5-1`, `claude-fable-5`
- Mythos: `claude-mythos-5-2`, `claude-mythos-5-1`

That makes nine model IDs across four families.